What does GitHub actually say about a run when it vouches for it? A developer on a parking-payments app needs to know before deciding which GitHub Actions jobs may call the Claude API, and has been guessing from the runner's logs.

In Workload Identity Federation (WIF), the workflow's GitHub identity token is exchanged for a short-lived Anthropic access token. Decoded, the identity token holds claims, which are named fields describing the workflow run:

```json
{
  "iss": "https://token.actions.githubusercontent.com",
  "sub": "repo:your-org/your-repo:ref:refs/heads/main",
  "aud": "https://api.anthropic.com",
  "repository": "your-org/your-repo",
  "repository_owner": "your-org",
  "ref": "refs/heads/main",
  "sha": "abc123...",
  "workflow": "CI",
  "actor": "octocat",
  "event_name": "push"
}
```

These claims are the material that an Anthropic federation rule matches against when it determines which runs can authenticate. In this sample, `event_name` shows a push, `ref` names the main branch, and `aud` holds `https://api.anthropic.com`, the audience passed when the token was requested.